Tomás runs a language-tutoring app, and his first attempt checks an array on a timer to see whether the student has typed something for Claude. With streaming input in the TypeScript Agent SDK, the prompt generator can instead sleep on a promise until a message or a close event wakes it:

```typescript
import type { SDKUserMessage } from "@anthropic-ai/claude-agent-sdk";

const pending: string[] = [];
let wake: (() => void) | null = null;
let closed = false;

function pushMessage(text: string): void {
  pending.push(text);
  wake?.();
}

function closeInput(): void {
  closed = true;
  wake?.();
}

async function* userMessages(): AsyncGenerator<SDKUserMessage> {
  while (true) {
    const text = pending.shift();
    if (text !== undefined) {
      yield { type: "user", message: { role: "user", content: text }, parent_tool_use_id: null };
    } else if (closed) {
      return;
    } else {
      await new Promise<void>((resolve) => (wake = resolve));
      wake = null;
    }
  }
}
```

His input handler calls `pushMessage()` per message and `closeInput()` when the chat closes, and `userMessages()` becomes the `prompt` of `query()`. The generator yields queued text first, so it returns only when `pending` is empty and `closed` is true.